A support tool that shows the manual paragraph behind each of Claude's answers has to be built on the Messages API. The feature producing those paragraph references is citations, enabled on a `document` content block, as in this Python dictionary:

```python
{
    "type": "document",
    "source": {
        "type": "text",
        "media_type": "text/plain",
        "data": "The grass is green. The sky is blue.",
    },
    "citations": {"enabled": True},
}
```

No other API is listed with citation support, and Claude Managed Agents is explicitly marked as not offering the feature.